**Worked example: saving a quote with Claude for Manufacturing in Cowork**

Suppose an estimator working in Cowork asks the Claude for Manufacturing plugin for a customer quote with the reference `Q-EXAMPLE-MEDICAL-4402A-01`. Cowork lets the person download from a file card, and the plugin's shared reply rules say that a document should be saved as a file in such a session, in addition to appearing in the reply.

*Choosing formats.* A customer quote is a controlled document, so it becomes a `.docx`. The internal cost sheet is a table someone works in, so it becomes an `.xlsx`.

*Choosing a writer.* The rules prefer the session's own Word or Excel skill, and Cowork has both. In a session without them, the skill would use `python-docx` or `openpyxl` where already installed. It never installs a package for this and never hand-builds the file's XML, because a file Word cannot open is worse than none.

*Applying the template.* A controlled document keeps the structure that the `onboarding` skill, which sets up the plant, captured. If that example is a `.docx` in the documents folder, the Word copy starts from it. Otherwise the quote takes a plain layout and retains the *template not on file* flag that it already carries.

*Dividing the content.* The customer's file holds only what the sendable block holds. Hours, rates, margin and the cost build-up are internal figures; they go into the cost sheet and never into the customer's file.

*Naming.* Each name states what the file is, followed by its reference, and the reply mentions each file:

```
quote-Q-EXAMPLE-MEDICAL-4402A-01.docx
cost-sheet-Q-EXAMPLE-MEDICAL-4402A-01.xlsx
```